Priya maintains a small server that asks the connected client to have a language model summarize support tickets. Before upgrading to the newest protocol release, she wants to know whether the message shapes she builds by hand are about to disappear.

Her server uses sampling in the Model Context Protocol (MCP), the `sampling/createMessage` request that a client answers with a model-generated message. Five of the types listed under that method are `SamplingMessage`, `SamplingMessageContentBlock`, `ToolChoice`, `ToolResultContent` and `ToolUseContent`. All five are deprecated as of protocol version 2026-07-28, under SEP-2577.

Deprecated does not mean removed. These types stay in the specification for at least twelve months, so Priya's shapes are still defined in the 2026-07-28 schema. The MCP deprecated features registry is the place where she can look up their status.